**Where administrators add plugins and connectors in Claude for Government**

Dana has just been made an organization owner at a state transportation agency. Two requests are waiting: the communications team wants its writing instructions available to staff, and the planners want Claude to reach the agency's search tool. She doesn't know where either one goes.

Both are handled in the Claude for Government admin portal, under **Settings > Config**, by tenant administrators and organization owners. The writing instructions, packaged as a skill or a plugin (a package that changes how Claude works), go on the **Plugins** card. The search tool is added as a connector, which gives Claude access to another service, on the **Connectors** card. Dana opens **Settings > Config** and uses the **Plugins** card for the first request and the **Connectors** card for the second.